Two sister apps at an astronomy club each have a fresh quality score. The stargazing planner's maintainer wants to push its number higher. The telescope-buying guide's maintainer wants to switch to a newer Claude model and has not yet done so.

Both built their evals (reviewed inputs, a validated grader, a runnable script and a baseline score) with the claude-api skill's `/claude-api build-eval` command. The reason each wanted an eval decides what comes next.

For the planner, the next command is `/claude-api hillclimb`, which fits when the aim is to hill-climb on the eval, meaning working the score upward. For the buying guide, it is `/claude-api migrate`, which fits a move to a newer model that has not been made yet. Both paths depend on running the eval again, so committing it to the repository is the recommended choice.